An infrastructure administrator, Farah, runs an agent whose commands execute in a sandbox. When one of those commands tries to reach the network, she wants to see the destination before saying yes.

With the Claude Agent SDK, this request comes to the `canUseTool` callback, the function in the query options that receives approval requests (`can_use_tool` in Python). If the tool name is `"SandboxNetworkAccess"`, a sandboxed command needs network access. The host it needs is in the `host` field of the input argument. This Python callback displays it:

```python
from claude_agent_sdk.types import PermissionResultAllow, PermissionResultDeny


async def can_use_tool(tool_name, input_data, context):
    if tool_name == "SandboxNetworkAccess":
        print(f"Host: {input_data.get('host')}")
    else:
        print(f"Tool: {tool_name}, input: {input_data}")
    if input("Allow this action? (y/n): ").lower() == "y":
        return PermissionResultAllow(updated_input=input_data)
    return PermissionResultDeny(message="User denied this action")
```

Farah now reads the host name on screen and decides for each request.